A product manager rewrote the build plan that tells an autonomous coding agent what app to make, merged the edit to `main`, and found the agent still following the old wording. She is working with Anthropic's riv2025-long-horizon-coding-agent-demo, an archived repository from the AWS re:Invent 2025 demo, where merging to `main` alone does not update the running agent.

The cause is one line in the Dockerfile:

```
COPY prompts/ ./prompts/
```

That line bakes the prompt files into the Docker image at `/app/prompts/` when the image is built. An image built before her edit still holds the old copy. To get the new plan to the agent, she has to rebuild the image and push it, using the ECR URI that `make show-config` reports:

```bash
docker build --platform linux/arm64 -t <ECR_URI>:latest .
docker push <ECR_URI>:latest
```